**Why does the connection ID column in my database go null after the first token renewal?**

*We use Claude Platform OAuth for customer billing and overwrite the row with each token response.*

Your overwrite is erasing it. On a `billing:attribution` connection, which bills a customer's Claude organization for the Claude API requests they direct, the token endpoint sends `connection_id` just once: in the response to the `authorization_code` grant, when you exchange the code. It looks like `ocon_01HV9Z`. A response to the `refresh_token` grant has no such field.

Save the ID at the code exchange and have refreshes update only the token fields. You can later pass that ID to the revocation endpoint to end the connection. Claude Platform OAuth is in beta, so this behavior can change.